**Q: I'm new to vendor paperwork, and I keep seeing "DPA" and "SCCs" in connection with Claude for Work. I assumed DPA meant "data protection agreement." What do the letters stand for, and are these two things related?**

In Anthropic's usage, DPA is short for Data Processing Addendum, so your guess was close but differs in both of the last two words. SCCs is the abbreviation for Standard Contractual Clauses. The two are related: Anthropic's DPA comes with SCCs.

For Anthropic's commercial products, such as Claude for Work and the Claude API, the DPA with its SCCs is automatically part of the Commercial Terms of Service, and accepting those terms accepts the DPA too. Use of Claude through a third-party platform or service provider falls under that platform's terms of service.